Late on a Sunday, a second-year law student counts days on a calendar for a client who was served with a federal complaint. He slips a month and writes down a date about fifty days out. Will anything notice?

If his clinic uses Anthropic's legal-clinic plugin (Claude for Law School Clinics), he enters the date through this flow:

```
/legal-clinic:deadlines --add
```

The flow compares a student-entered due date with a plausibility range, a rough window for that deadline type. A federal civil answer is listed at about 21 days after service (60 / 90 if waived), and a date outside the range is flagged for re-check. The skill does not compute deadlines. It exists to catch gross arithmetic errors in the student's own work, so he still has to recount the days himself against the governing rule.